Your own certificates are the right choice over a setup token for a Claude Enterprise MCP tunnel in any of four cases:

1. The deployment can't be given a setup token or access to `api.anthropic.com`.
2. The certificate authority (CA) key must stay out of the deployment.
3. You deploy with `kubectl apply` or Kustomize.
4. Several clusters should share one CA.

Cases 2 and 3 specifically require your own server certificate. If no case fits, use a setup token.